An agency's technical lead, Noor, oversees projects that run in many places: one on Bun, one on Cloudflare Workers, one on Nitro and several on plain Node.js. She would like every team to call Claude through AWS Bedrock with the same JavaScript library and needs to know which projects qualify.

The Anthropic SDK for AWS Bedrock (`@anthropic-ai/bedrock-sdk`) supports these runtimes:

- Node.js 18 LTS or later, in non-EOL versions, meaning releases that have not reached end of life
- Deno v1.28.0 or higher
- Bun 1.0 or later
- Cloudflare Workers
- Vercel Edge Runtime
- Nitro v2.6 or greater
- Jest 28 or greater with the `"node"` environment

Noor compares each project's version against these minimums. A project on Nitro v2.5 would need an upgrade first. She also notes two exclusions: React Native and Jest's `"jsdom"` environment are not supported at this time.